Preparing a banquet quote at a catering company draws on nine uploaded folders of know-how, from portion math to staffing ratios and the proposal layout. Guessing that so many would not fit together, the developer split the job into three API calls and stitched the answers by hand.

The Claude API accepts up to 20 Agent Skills in each Messages API request. A Skill is a folder of instructions, scripts and resources, and Skills listed together compose to handle complex workflows, so one request can cover the whole quote.

The developer puts all nine entries in `container["skills"]`, each with a `type`, a `skill_id` and an optional `version`. Adding Anthropic's `xlsx` and `pptx` Skills brings the count to eleven, still within the limit. The request also needs `tools=[{"type": "code_execution_20250825", "name": "code_execution"}]`. Skills that the quote does not use are better left out, since including them affects performance.